Showing that a remembered fact changes a commerce agent's pick in the next session requires a search query returning two items: one the fact favors and one it rules out. The search gets run first, and the case is written afterwards. Two more cases complete the memory coverage, namely writing a remark worth keeping, and refusing an identifier or excluded content silently, so that nothing is saved and the person sees no error. This three-case approach comes from the commerce-evals skill in anthropics/commerce-agents.